**Finding a member's email, name or role from a user ID**

An organization member's email address, name and role can be read from one JSON object, under the keys `email`, `name` and `role`. The same object in the Claude API reference's sample also carries `id`, `added_at` and `type`, with `"Jane Doe"` as the `name` and `"user@example.com"` as the `email`. That object is the example 200 response of Get User, the beta organization endpoint at `GET /v1/organizations/users/{user_id}`.